An app's address or access to its code is the starting input for one way of producing a web app video with AI voiceover. From either input, the user's AI writes a script, and a recording tool makes the video and returns it. That tool is Screen Browser, whose plugin listing in the Claude marketplace describes the flow this way: "Give your AI the app's address, or let it read your code: it writes the script, Screen Browser records the video and hands it back."